**Once a healthcare AI feature ships with a good interface, is the design work done?**

Not in Epic's view. Seth Hain, the company's SVP of R&D, told Anthropic that the user experience needs to continue to adapt, and that the AI in use today has to help acclimate people across healthcare to what is continuing to come. He said a number of people at Epic spend a lot of time on this. They think about how product design evolves through different stages as both the models and the agentic capabilities keep improving, and they help users activate these tools effectively.